A wealth adviser compares two valuations. One company owes lenders more than it holds in the bank, and the other holds more cash than it owes. He cannot remember which way each balance moves the shareholders' portion.

The dcf-model skill, which Claude follows to build discounted cash flow models and which belongs to the model-builder plugin in Anthropic's anthropics/financial-services GitHub repository, settles it with one definition:

```
Net Debt = Total Debt - Cash & Equivalents
```

The sign decides the adjustment from enterprise value to equity value. If net debt is positive, it is subtracted from enterprise value and reduces equity value. If it is negative, a position called net cash, the amount is added to enterprise value and increases equity value. The indebted company's equity value therefore ends up below its enterprise value, and the cash-rich company's ends up above it.